**Driving a hosted browser through page structure**

Some tasks happen entirely on web pages, such as filling in a form, switching tabs, or noticing a download. For these, Claude can work inside the viewport of a browser that the developer's application hosts, with no full desktop involved. Screenshots and clicks are still there, but Claude also reads the accessibility tree, elements, forms, and tabs, and can use element references, form input, tab management, and download reporting. File upload is opt-in. This client toolset is the browser use tool, `browser_toolset_20260801`, released August 19, 2026.